A code-review bot runs in its own Claude workspace, and its scheduler finds request and input caps there but no output cap. The developer wonders whether output is unrestricted. This shortened entry from the Rate Limits API's default workspace response (`/v1/organizations/workspaces/{workspace_id}/rate_limits`, Admin API credentials required) shows the situation:

```json
"models": ["claude-opus-5-5", "claude-opus-5-6"],
"limits": [
  { "type": "requests_per_minute", "value": 1000,
    "org_limit": 4000, "source": { "type": "workspace" } },
  { "type": "input_tokens_per_minute", "value": 500000,
    "org_limit": 10000000, "source": { "type": "workspace" } }
]
```

The default response lists only overrides. Within a group that is present, a limiter type missing from `limits[]` has no workspace override, so the workspace inherits the organization's value for it. This group overrides two limiters and inherits the organization's `output_tokens_per_minute`. The scheduler can read that number from `/v1/organizations/rate_limits` or by passing `include_inherited=true` on the workspace request.